**How old memory notes can reach Anthropic after a migration**

Notes that Claude kept while Claude Desktop ran on a cloud provider can reach Anthropic once a Claude Enterprise task reads them. They get within a task's reach by being duplicated verbatim on the same computer, becoming the user's memory there and the memory of each migrated project, with no chance for the user to pick or check them first. This copy is memory migration, which Anthropic enables per organization and which runs only on computers with `importThirdPartyHistoryIntoOrgUUID` deployed.